**How AWS credentials could become readable in Claude's sandbox**

With a Claude Tag AWS role connection, suppose the IAM role has permission to assume a second role and Claude is able to call the AWS Security Token Service directly. AWS would return that second role's credentials, and they would be readable in the sandbox. Removing Claude's direct STS access doesn't break sign-in, which Anthropic's side sends to STS with no host entry needed. The entry to take out of **Allowed hosts** once verification is done is `sts.amazonaws.com`.